# Briefing: configuration to review when moving through Claude Code 2.0.35 to 2.0.62

This briefing is for people who maintain settings for Claude Code, Anthropic's agentic coding tool. It covers what was deprecated, moved, reverted or added.

**Deprecated.** `includeCoAuthoredBy` was deprecated in 2.0.62. Its successor is the `attribution` setting, which customizes the bylines on commits and pull requests. Version 2.0.62 also began marking one option in multiple-choice questions as "(Recommended)" and moving it to the top of the list.

**Removal announced.** On Windows, 2.0.58 changed where managed settings are looked up. They prefer `C:\Program Files\ClaudeCode` if that folder exists. Anthropic stated in the same release that support for `C:\ProgramData\ClaudeCode` would be removed in a future version.

**Moved.** Version 2.0.35 migrated `ignorePatterns` out of project config and into deny permissions in the localSettings.

**Reverted.** VSCode support for multiple terminal clients connecting to the IDE server at the same time shipped in 2.0.60. Responsiveness issues led to its reversal in 2.0.61.

**Added.** Three options became available early in this range:

- The `CLAUDE_CODE_EXIT_AFTER_STOP_DELAY` environment variable (2.0.35) exits SDK mode automatically after a specified idle duration, which is useful for automated workflows and scripts.
- Output style frontmatter accepted the `keep-coding-instructions` option from 2.0.37.
- Notification hook events gained matcher values, also in 2.0.37.